An executive-assistant or chief-of-staff agent built in an Agent SDK workshop breakout (`anthropics/agent-sdk-workshop`, Python) needs to look at a calendar, find a meeting time and draft an email. The workshop's pre-built tools for those jobs are `get_calendar`, `find_meeting_slot` and `draft_email`, with `calendar.json` as the file behind them. All three arrive together under one tool category, `schedule`, once that name appears in the `TOOL_CATEGORIES` list of `config.py`.

```python
TOOL_CATEGORIES = ["schedule"]
```